`auto_raise` is a read-only field on a spend limit that describes an automatic raise, or is `null` when there is none. Only a Claude Enterprise member's per-user limit can have one. In the example response of the Claude API's beta Approve Spend Limit Increase Request endpoint, a non-null value has three fields:

```json
"auto_raise": {
  "expires_at": "2019-12-27T18:11:19.117Z",
  "reverts_to": {
    "amount": "50000",
    "type": "amount"
  },
  "spend_limit_increase_request_id": "spend_limit_increase_request_id"
}
```

Anthropic reverts the limit some time after `expires_at`.